**When I launch Claude Code in a folder, which files can it see? And does it know what branch I'm on?**

Running `claude` in a directory gives Claude Code access to the files in that directory and in its subdirectories. That is not necessarily the boundary: it can also reach files elsewhere, depending on your permission mode, so check the mode if files outside the project matter to you.

As for the branch, yes. Claude Code gains access to your git state, which covers three things: the current branch, any uncommitted changes, and the recent commit history.